**Worked Example: A Non-Lawyer Charts a Contract Claim**

Suppose a user whose role is set to Non-lawyer runs `/claim-chart --civil` from the litigation-legal plugin in Anthropic's claude-for-legal repository. The chart covers five elements, with the states shown in the skill's own sample table:

| # | Element | State |
|---|---|---|
| 1 | Existence of a contract | supported |
| 2 | Plaintiff's performance | disputed |
| 3 | Defendant's breach | gap |
| 4 | Causation | needs-discovery |
| 5 | Damages | disputed |

Because elements are jurisdiction-specific, the skill treats its template library as a baseline, and the controlling pattern jury instruction or statute decides the list. The spreadsheet's `_elements` sheet records which authority was used, such as a CACI or NYPJI instruction, a federal circuit pattern charge, a statute or a Restatement section (a patent chart would cite its claim parse). The skill says this record makes the chart auditable.

After writing the files, Claude is to give a one-screen readout: count, target, jurisdiction, phase, element counts by state (here one supported, two disputed, one gap and one needs-discovery), the gap list as the priority item, and file locations. It includes the reminder that each cell is a lead and that the chart is not a contention, brief or order of proof.

The Non-lawyer role adds a warning that the chart is a research draft. Serving contentions, filing a brief or relying on it for a merits opinion has Rule 11 and substantive legal consequences, so an attorney in the relevant jurisdiction must review it first. A one-page brief for that attorney accompanies the chart, covering claim or patent, side, jurisdiction, phase, elements, supported/gap/needs-discovery counts and the three most load-bearing open questions.